**Decision guide: scVI or scANVI, and which way to train scANVI**

scVI and scANVI are models for integrating single-cell RNA-seq datasets across batches. The scvi-tools skill in Anthropic's bio-research plugin has an integration reference that settles the choice mainly by whether cell type labels exist.

**Are there no labels, or is the analysis exploratory?** Use scVI, which needs no labels.

**Are there labels for all or some of the cells, and is better biological preservation wanted?** Use scANVI, which extends scVI with cell type labels. Labels are required, though partial labeling is fine. They belong in `adata.obs`, the per-cell annotations of the AnnData object, for example in a `cell_type` column. Cells without a label are marked "Unknown".

**Which training route for scANVI?** The reference offers two and recommends starting from a trained scVI model. scVI is trained first for up to 200 epochs, scANVI is initialized from it, and the fine-tuning needs fewer epochs, 50 in this case.

```python
scvi.model.SCVI.setup_anndata(adata, layer="counts", batch_key="batch")
scvi_model = scvi.model.SCVI(adata, n_latent=30)
scvi_model.train(max_epochs=200)

scanvi_model = scvi.model.SCANVI.from_scvi_model(
    scvi_model, labels_key="cell_type", unlabeled_category="Unknown"
)
scanvi_model.train(max_epochs=50)
```

The alternative is training scANVI from scratch. On this route the label column is named at registration, and the scANVI model itself trains with `max_epochs=200`.

```python
scvi.model.SCANVI.setup_anndata(
    adata, layer="counts", batch_key="batch", labels_key="cell_type"
)
scanvi_model = scvi.model.SCANVI(adata, n_latent=30, n_layers=2)
scanvi_model.train(max_epochs=200)
```